**Explaining a moderation decision months later**

An auditor may ask why an item was blocked long after the decision, and a policy team may want to see how a draft ruleset would have treated past content. Both needs are met by storing, per review, the content itself, the fields extracted from it, the ruleset version used, the context, the verdict and the trace of rule checks, while never modifying a ruleset once it exists. Immutable rulesets plus per-review records are the production practice set out in "Content policy enforcement with Claude" from the Claude Cookbook.